An Admin API key and the host `https://api.anthropic.com` are not the only route to reading configured Claude rate limits. On one cloud platform, a developer substitutes that platform's own base URL and credentials and calls the limit-reading endpoints of the Rate Limits API there. The platform is Claude Models on Google Cloud (Anthropic managed).